**Q: To lock certain people out of a plugin in Claude Enterprise, can I just put them in a group set to "Not available"? I figured it resolves like group spend limits.**

That won't reliably block them. Group plugin access exists to enable a tool for teams that need it and isn't meant as a security boundary, so a member in several groups gets the most permissive setting. Spend limits work differently: they apply the highest or lowest group value, depending on your "When members have more than one limit" setting (previously called "Member limit from groups"). To hard-block a plugin, reverse your approach. Set its org-wide preference to "Not available," then grant access only to the groups that should have it.